**Q: If I keep missing the same card in `/law-student:flashcards`, it sends me to the Socratic drill, right? After how many misses?**

That's correct, and the threshold is two. The flashcards skill in the law-student plugin of Anthropic's claude-for-legal repository tells Claude to route a card that has been wrong two or more times to `/law-student:socratic-drill`, the plugin's skill that asks you questions and pushes back on sloppy reasoning, so you can work through the concept verbally.

The skill gives its reason in these words: "flashcards aren't enough for concepts you don't actually understand". Cards serve memorization, so repeated misses on one card are handled as a gap in understanding that calls for a different kind of practice.